**Why MOIC shows two decimals when other multiples show one**

Two decimals give extra precision, so MOIC (total proceeds over total investment) and detailed ratios in a leveraged buyout spreadsheet use the Excel format `0.00"x"`, while ordinary multiples use the one-decimal `0.0"x"`. Percentages take `0.0%`. Currency takes either `$#,##0;($#,##0);"-"` or `$#,##0.0`, chosen according to the template in use. Every cell holding a number aligns to the right. These standards come from lbo-model, a skill in the model-builder agent plugin of Anthropic's financial-services repository on GitHub.